**Q: My worry with any bundled knowledge pack is that it's a snapshot. Won't the claude-api skill go stale the moment a new Claude model ships?**

According to Anthropic, no. The company says the claude-api skill, which gives Claude its detailed knowledge for writing Claude API code, stays current as Anthropic's SDKs change. Its claim covers both kinds of change a developer would worry about: the release of a new model and the addition of a new feature to the API. Anthropic puts it this way: "When a new model is released or the API gains a feature, Claude already knows."